Requests reach a university department administrator through hallway chats and scattered notes, and she wants a simple way to pass some of them to AI helpers while staff still set priorities. Anthropic's article on how Slack builds human-agent teams suggests three practices for handoffs. Start the day with agent-built briefings: recaps, escalations, meeting prep and web roundups suit agents well, with human review. Anchor the work in a shared channel, so humans and agents can triage it together while humans lead on prioritization. Make lightweight signals actionable. The example comes from the channel of Jaime DeLanghe, Slack's Chief Product Officer, where an emoji reaction adds an item to the list and an agent picks up the task. The administrator could gather requests in one channel and adopt a similar signal.